The `date` query parameter of the Claude API's beta Get Project Usage endpoint (`GET /v1/organizations/analytics/projects`) selects the day whose project activity is returned. It is optional, is read as a UTC date in YYYY-MM-DD format, and cannot be earlier than 2026-01-01. Send either `date` or `starting_date`, never both. The endpoint requires a Claude Enterprise plan and a key with the `read:analytics` scope.

```bash
curl "https://api.anthropic.com/v1/organizations/analytics/projects?date=2026-03-15" \
    -H 'anthropic-version: 2026-10-21' \
    -H "Authorization: Bearer $ANTHROPIC_API_KEY"
```